Speeding up a lawyer's review, without removing it, is the stated role of Anthropic's legal plugins. Whatever they produce counts as a draft: it is not a legal conclusion, it is not legal advice, and it does not stand in for a lawyer. An attorney still checks it, verifies it and accepts professional responsibility for "anything that leaves the building." These terms are set out in the README of Claude for Legal (anthropics/claude-for-legal).